Mercado Pago is a plugin listed in the Claude marketplace and described there as a Mercado Pago integration toolkit for Claude Code. Its short description sets out a simple structure: a single agent routes work to four skills, each with its own job. The first, `mp-integrate`, is an integration wizard. The second, `mp-webhooks`, supplies a webhook receiver scaffold and diagnostics. The third, `mp-test-setup`, deals with test users, credentials and test cards, and the fourth, `mp-review`, runs quality and security checks.